**Q: I'm curious what people did about approval prompts before Claude Code had auto mode. Did anyone roll their own workaround?**

Kai Zhou, a staff software engineer at Nuro, started prototyping one, according to Anthropic's August 7, 2026 article on auto mode. His internal stand-in was a hook that sent each pending action to a small model, auto-approved the routine 90 percent of the time, and routed anything sensitive to Slack for a human to review. The prototype answered a real tension at Nuro. Engineers hated babysitting approval prompts, but from a company security and legal standpoint, skipping permissions outright was too dangerous to sanction. When auto mode shipped, with a classifier that evaluates each action and blocks potentially harmful ones, Zhou shelved the side project.